Forty minutes into a checkout outage, Rafael is coordinating the response while latecomers and a sales director keep asking where things stand. Each answer pulls him away from the work. The claude-tag-oncall plugin for @Claude in Slack has a skill for this, `incident-sitrep`, which posts a sitrep, a short situation report giving the current picture. The plugin's README suggests asking for one during a real incident whenever someone joins late or a stakeholder asks where things stand. Rafael types "@Claude sitrep" in the incident channel. The README also suggests letting it keep the cadence, with wording such as "every hour until resolved", so that the person running the incident doesn't have to. Rafael therefore follows up with "@Claude post a sitrep every hour until this is resolved".